**We summarize in the background and keep the most recent turns word for word. I'd heard that design always loses Claude's reasoning on the newer models. Still true?**

Not everywhere. On models with preserved thinking (Claude Fable 5.2 is one), rewriting earlier history on the client invalidates later thinking blocks, and without a beta these shapes have no natural append-only form. The Claude API beta `compact-2026-09-04`, called on-demand compaction, provides one for both background compaction and keep-tail compaction. Append-only means that nothing already sent gets changed.

The beta is available only on certain models and platforms. The Compaction and preserved thinking page names them, so check availability first. If your product can use it, measure it as one more scheme alongside your other options.